**Q: We're adding video to our iPhone app with Zoom Contact Center, and I vaguely remember a long method name that had something to do with rejoining. What is it called exactly?**

A: The name is:

```
handleRejoinVideoOpenURL:item:videoDelegate:complete:
```

The iOS reference map in the contact-center skill of the Zoom plugin for Claude lists it as the key video method of the Zoom Contact Center iOS SDK, and it is the only entry in the map's video group. The name has four colon-terminated parts: `handleRejoinVideoOpenURL:`, `item:`, `videoDelegate:` and `complete:`. The plugin is partner-built and lives in Anthropic's knowledge-work-plugins repository on GitHub.